The CRA entry point table in the math reference of Anthropic's `k12-lesson-differentiation` skill gives each student tier a starting place on the Concrete–Representational–Abstract sequence. Students in the Below tier begin with Concrete work (a manipulative or physical model) and move to Representational work (a diagram or visual model). The At tier goes from Representational to Abstract, meaning symbolic or numeric work. The Above tier starts at Abstract and moves to Connection, which covers generalization, structural insight or a forward standard. The table is part of rule R3, teaching up via a named prerequisite.